A café owner signed up for Claude Pro through the Apple App Store and now wants the Team plan for herself and her managers. A friend who made the same move told her that his old subscription was cancelled automatically and the leftover days were refunded, and she assumes hers will go the same way.

That depends on where the subscription was bought. Her friend bought directly from Anthropic, where an in-place upgrade from Pro, Max, or Ultra to Team cancels the individual subscription automatically with a prorated refund. For Google Play purchases, Anthropic asks Google Play to cancel and refund unused time.

For subscriptions signed up for through the Apple App Store, in-place upgrades work differently. She shouldn't rely on her friend's experience; the Help Center article "Get started with the Team plan" has the information to read before upgrading.